**Deploying `autoMode` managed settings on macOS and Windows**

Claude Code's `autoMode` settings, the rules for the Auto mode safety classifier, can reach Claude Desktop on 3P devices through platform policy as well as a `managed-settings.json` file. A macOS configuration profile for Claude Code uses the same keys as that file, with nested settings as dictionaries and lists as arrays. A Windows registry policy holds the file's JSON in the `Settings` value under `HKLM\SOFTWARE\Policies\ClaudeCode`.